**Q: We already pay for Claude Enterprise, so I assumed we're under a BAA by default. Is that right?**

No. Standard Claude Enterprise plans don't include Business Associate Agreement (BAA) coverage without action from a Primary Owner. Two things must happen before Claude Enterprise features are covered:

1. The organization's Primary Owner activates HIPAA compliance in the HIPAA-ready Claude Enterprise organization settings, under "Data and privacy."
2. The Primary Owner accepts Anthropic's BAA.

These steps fit together, because the Primary Owner can accept the BAA directly while activating HIPAA compliance in that settings area. Claude Code (local mode) and Claude Cowork (local mode) need one more step: the Primary Owner must also apply the HIPAA configuration to both products.